**Rules for `provider_config.bucket_name`**

`provider_config.bucket_name` names the Amazon S3 bucket in a Claude Admin API registration for customer-owned storage, part of Enterprise Frontier Safeguards (EFS, beta). A valid value, such as `acme-claude-retention`, meets all of these conditions:

- It is globally unique.
- It has 3 to 63 characters, drawn from lowercase letters, digits and hyphens.
- Its first and last characters are letters or digits.
- It has no dots.

If the setup file from the Claude Console creates the bucket, don't reuse the name of a bucket that you already own.